**How big is the file before I pull it down?**

*An Agent Skill generated a deck and I've got its ID. I'd rather know the size, and what it's called, ahead of downloading. Possible? And is the size in KB?*

Yes, through the Files API's metadata call, and the size is in bytes. With the Anthropic Python SDK, pass the ID to `client.files.retrieve_metadata`, then read `filename` for the name and `size_bytes` for the size:

```python
client = anthropic.Anthropic()
file_id = "file_011CNha8iCJcU1wXNR6q4V8w"

file_info = client.files.retrieve_metadata(file_id=file_id)
print(f"Filename: {file_info.filename}, Size: {file_info.size_bytes} bytes")
```

Fetching the content is a separate call, `client.files.download(file_id=file_id)`. The `file_id` for a Skill-generated file comes from the code-execution tool result blocks in the Claude Messages API response.